A co-working chain offers every member a desk-booking assistant that should remember seating preferences. Its developer has sketched one folder per member on the company's server and wants to know whether Claude can be made to work with that layout.

The memory tool leaves this decision to the application, where all memory lives. Claude addresses its notes with paths under `/memories`, but that path is only a prefix. The handler, which is the developer's code that executes Claude's requested operations, translates the prefix into real storage. A per-user directory is one suitable target, and keys in a database are another. Here the handler would resolve `/memories` to the folder of whichever member is chatting.

One security rule comes with that freedom. The handler has to confine every operation to `/memories` and reject any path outside it, a safeguard called path traversal protection.